**Why do some cells in my hillclimb report stay uncoloured when the variant scored differently from the baseline?**

The difference is probably within noise. In the hillclimb/v2 `state.json` schema, a `Variant` (one version being compared) has an optional `paired` field holding the paired per-case delta versus baseline for each split and criterion:

```ts
paired?: { [split]: { [metric_id]: PairedDelta } }
// PairedDelta:
// { mean: number, ci_lo: number, ci_hi: number, n: number, significant: boolean }
```

A `PairedDelta` summarizes variant-minus-baseline differences over cases present in both, and `significant` is true when its confidence interval excludes zero. The renderer uses `.significant` to gate cell heat-tinting, so within-noise differences stay neutral. The numbers remain in `paired` for audit, where you can check `mean`, `ci_lo` and `ci_hi` yourself.